`anthropic-java` is the artifact name of the Anthropic Java SDK, the library a Java application uses to work with Claude Managed Agents (beta). It sits under the group `com.anthropic`, and the declaration below uses version `3.27.0`. In a Maven project the dependency is written as XML:

```xml
<dependency>
    <groupId>com.anthropic</groupId>
    <artifactId>anthropic-java</artifactId>
    <version>3.27.0</version>
</dependency>
```

A Gradle build joins the same three values with colons: `implementation("com.anthropic:anthropic-java:3.27.0")`.